`multiagent_20261001` is the multiagent type that gives an agent dynamic workflows on a self-hosted Claude Managed Agents server. Dynamic workflows (beta) let the agent write a script that starts many agents, which the server executes as a workflow run. An agent of this type has workflows unless its definition turns them off. It can also begin a run on its own initiative, without anyone asking for one.